# Code review: an `sshHostAllowlist` for Claude Desktop on 3P

The change below edits `/etc/claude-desktop/managed-settings.json`, Claude Desktop's Linux configuration file. It is meant to enable SSH remote sessions, which are Code sessions whose Claude Code engine runs on an SSH host, in Claude Desktop on third-party (3P) 1.40609.0 or later.

```json
{
  "sshHostAllowlist": "build01"
}
```

**Blocking: wrong type.** Anything other than an array of strings counts as `[]`, which means off. An administrator-delivered `[]` also overrides any `sshHostAllowlist` in the device's Claude Code managed settings, whereas an unset key lets that Claude Code allowlist take effect.

**Blocking: alias instead of hostname.** `build01` is an alias in our users' `~/.ssh/config`, with `build01.corp.example.com` as its `HostName`. Claude Desktop compares entries with that `HostName`. It falls back to the host as entered only if the SSH configuration has no entry for it or can't be evaluated. List the resolved name. If sessions pass through jump hosts, those need a matching entry as well.

Suggested replacement, which also covers the development servers:

```json
{
  "sshHostAllowlist": ["build01.corp.example.com", "*.dev.example.com"]
}
```

**Notes on the entries.**

- An entry can be an exact hostname, an IP address or a `*.` wildcard.
- The wildcard already covers `dev.example.com` itself and subdomains at every depth, so the bare domain needs no separate line.
- Letter case and a `user@` prefix make no difference, so per-user entries are unnecessary.
- Every port on a matching host is allowed.
- `["*"]` would open the feature to any host; keep the list to hosts we trust.

**When porting this.** A `.mobileconfig` or registry policy carries the array as a JSON string, and a bootstrap response nests the key in `codeSurface`.